Anthropic's team supported Graphite, the developer platform with a Claude-powered code reviewer, by giving guidance on evaluation frameworks and implementation strategies through a dedicated Slack channel. When Graphite's October 2024 launch faced unexpected demand, Anthropic quickly helped scale Graphite's rate limits to meet customer needs, according to Anthropic's case study on the company.